A report produced by the `performance-report` skill in Anthropic's Marketing plugin (knowledge-work-plugins repository) follows a numbered structure. Its first seven parts, in order, are Executive Summary, Key Metrics Dashboard, Trend Analysis, What Worked, What Needs Improvement, Insights and Observations, and Recommendations. The report therefore opens with the overview, and Recommendations is the seventh part.